An inspection tool attaches several large scans and a long manual to one Claude API call, and the call is refused for its size. Three remedies reduce the input: make the scans smaller by resizing or compressing them, send the manual in chunks, and cut older turns from any conversation history. These steps address the two causes, an oversized request body and oversized image data, of the error that the API calls 413 Request Too Large (`request_too_large`). Sending the identical request again will not succeed.